**`id_token` versus `access_token` after signing in with Claude**

`id_token` is the single token response field that tells an app who signed in through signing in with Claude, a Beta Service. It is returned only if `scope` includes `openid`. The response also holds an `access_token`, with `token_type` set to `Bearer` and `expires_in` set to `3600`, meaning a 1-hour lifetime. Sign-in makes no use of that access token, since the ID token already carries the person's details.